**Why srt denies the Windows browser caches outright**

Cookie and history databases, and pages fetched with the user's sign-ins, are stored in the browser caches under `Microsoft\Windows`. Anthropic Sandbox Runtime (srt) therefore denies them in its Windows (alpha) profile read grant instead of just leaving them ungranted. Under `%LOCALAPPDATA%\Microsoft`, the deny covers `Windows\INetCookies`, `Windows\INetCache`, `Windows\WebCache`, `IdentityCache`, `TokenBroker` and `OneAuth`. Five stores are denied there and under `%APPDATA%\Microsoft` alike: `Credentials`, `Protect`, `Vault`, `Crypto` and `SystemCertificates`. Together with the registry hives (`NTUSER.DAT*`, `ntuser.ini`, `ntuser.pol`, `UsrClass.dat*`), they are protected paths.